**TypeScript client for Voyage AI: the third official route**

The TypeScript client is Voyage AI's official library for that language, available alongside the `voyageai` Python package and plain HTTP requests. It has one setup condition for credentials issued by MongoDB Atlas: to work with an Atlas model API key, its `environment` option has to be set to this value:

```text
https://ai.mongodb.com/v1
```

MongoDB's documentation describes the setting under "TypeScript client".